An operations engineer wants her Linux bot's process to exit by itself once it is out of the video session, instead of lingering on the server. The session-join example in the Zoom plugin for Claude (anthropics/knowledge-work-plugins) handles this with a flag. Its Zoom Video SDK delegate class, `BotDelegate`, holds a `std::atomic<bool>` named `running_` that starts as true and is returned by `isRunning()`. The `onSessionLeave()` callback logs the departure and sets the flag to false.

```cpp
void BotDelegate::onSessionLeave() {
    printf("[EVENT] Session left\n");
    running_ = false;
}
```

In the example's `main.cpp`, a GLib timeout callback checks the flag and quits the main loop when it turns false:

```cpp
if (!del->isRunning()) {
    g_main_loop_quit(g_loop);
    return FALSE;  // Remove this timeout source
}
```

Leaving the session therefore ends the loop through that one shared flag.